Priya runs staff training at a logistics company. Every month she emails team leads to ask who has started or finished their Claude courses, and she pastes the replies into a spreadsheet. Her company is a Claude Enterprise organization, so she can pull this data directly instead.

The List Academy Enrollments endpoint of the Claude API returns the Academy Enrollments of the organization's members, each showing one member's progress in one Claude Academy course. A script sends a GET request to:

```
https://api.anthropic.com/v1/organizations/academy/enrollments
```

The request needs an Admin API key with the `read:academy` scope. The endpoint serves Claude Enterprise organizations only. Claude Platform (Claude Console) organizations cannot use it, and neither can organizations with HIPAA readiness enabled. The list covers only current members' enrollments that count toward the organization, and entries can disappear without notice, for example when a member leaves.